**Privilege handling for the vendor review memo**

The `vendor-agreement-review` skill in Anthropic's claude-for-legal repository notes that the review memo and the underlying agreement may be privileged, confidential, or both, and that the output inherits that status. It gives three handling instructions. The memo is distributed only within the privilege circle. It is marked and stored where privileged materials live. Before any external delivery, such as counterparty redlines or stakeholder summaries, the work-product header is stripped off.